Kwame has just set up an AI coding agent and is staring at an empty prompt. His backlog includes a sweeping redesign, and he isn't sure whether to hand that over on day one or begin with something modest.

Anthropic's article on agentic coding recommends starting Claude Code on smaller tasks to build confidence. It offers three examples: asking Claude Code to add error handling to an API endpoint, to refactor a complex component, or to write tests for uncovered code. The reasoning is that firsthand experience of its capabilities leads naturally to bigger work. From there, the article says, developers expand to more complex operations such as cross-cutting refactors, which are changes spanning many parts of a codebase, and architectural improvements. Following that advice, Kwame would pick one endpoint or one untested area first and leave the redesign for later.